`failed to download skill` is an expected line in the container log of `docker-memory/`, the self-hosted sandbox demo in anthropics/claude-quickstarts that adds a memory store to each session. The skills API takes the environment key, which is the credential the host uses to poll the self-hosted environment. This variant never puts that key in a container, so the download fails. The runbook points to the demo's README for more detail.